**Every checkbox is clear, yet a Cowork cloud session carries content**

*Q: We used Clear in Cowork monitoring, then re-entered our OpenTelemetry collector settings. All Content capture boxes are unchecked, but one older cloud session is exporting prompt text again. What did we miss?*

You have no saved selection. **Clear** removed it, and unchecked boxes aren't the same as a saved empty selection. Until you save a selection again, a Cowork cloud session that started while a checkbox was selected can carry that content again, even though every checkbox is clear.

Go to **Organization settings > Data and privacy** and, under **Monitoring**, click **Save with none selected**. That empty selection removes the content after the session next stops running, not immediately.